**Q: Got `FAIL` on `auth` from the tunnel client's `doctor` check. I'm about to escalate to the proxy admins for our Claude Enterprise MCP tunnel. Anything to try beforehand?**

Repeat the `doctor` command before you escalate. A deployment at Anthropic can produce a brief failure, so a single `auth` line starting with `FAIL` doesn't prove that your forward proxy is misconfigured.

A second failure is worth investigating. Check the forward proxy's address, check the required forward proxy settings that your network team configured, and look up the message among the tunnel client errors. After fixing the cause, run `doctor` once more. A pass needs an `auth` line starting with `OK` and a `path` line naming the forward proxy for both `relay.anthropic.com` hostnames.